**Does Java have a separate `AnthropicBedrock` client class like Python does, for Claude on Amazon Bedrock?**

Java handles it differently: you build an `AnthropicClient` and give it a Bedrock backend. `BedrockBackend.fromEnv()`, from `com.anthropic.bedrock.backends`, uses the default AWS credential provider chain:

```java
import com.anthropic.bedrock.backends.BedrockBackend;
import com.anthropic.client.AnthropicClient;
import com.anthropic.client.okhttp.AnthropicOkHttpClient;
import com.anthropic.models.messages.Message;
import com.anthropic.models.messages.MessageCreateParams;

void main() {
    AnthropicClient client = AnthropicOkHttpClient.builder()
        .backend(BedrockBackend.fromEnv())
        .build();

    Message message = client
        .messages()
        .create(
            MessageCreateParams.builder()
                .model("global.anthropic.claude-opus-4-6-v1")
                .maxTokens(256)
                .addUserMessage("Hello, world")
                .build()
        );

    IO.println(message.content());
}
```

The model string is the inference profile ID for Claude Opus 4.6 on the `bedrock-runtime` endpoint. On Bedrock, models numbered 4.6 or lower lack support for API version `2026-10-21`, the latest SDK's default, and can answer with a 400 error. Call them with the last major SDK version before that API version, and pin it.